# A forgotten report query can hold up the upgrade

An energy-trading analytics team runs its forecasting agents on self-hosted Claude Managed Agents on Kubernetes. One analyst often leaves a database client open on the server's database, sometimes with an unfinished transaction. The engineer handling the upgrade has stopped the servers and wants the restart to go through without stalling.

A new release does two things in order when it starts: it migrates the database, meaning it changes the schema, and then it starts the server. A long-running query can block that migration, and so can a long-running transaction.

On Kubernetes, the step before upgrading the server chart is therefore a look at `pg_stat_activity` in the database, which must show neither. The engineer spots the analyst's open transaction there, has it closed, checks again, and only then runs `helm upgrade` on the server chart.